**Reading an agent's details from the archive response**

After archiving a Managed Agents agent on the Claude API, a program can read the agent's details from the response. In the documented 200 example, `id` (for instance `agent_011CZkYpogX7uDKUyvBTophP`), `name`, `description`, `type` and `version` identify the agent. `created_at`, `updated_at` and `archived_at` are the time fields. The rest are `model`, `system`, `tools`, `skills`, `mcp_servers`, `multiagent`, `execution_identity` and `metadata`. These sixteen fields make up the example object of the beta Archive Agent endpoint.